Exposure from a leaked Microsoft Entra token grows with the lifetime that Anthropic's federation issuer accepts. With `max_jwt_lifetime_seconds` at `86400`, the value Azure managed identities need, the token stays exchangeable for a Claude API access token longer than under a shorter limit. Matching narrowly on `oid`, the managed identity's object ID, limits whose tokens qualify in the first place. The resource holding that match is the federation rule of Workload Identity Federation, and disabling that rule is the response to a leak.